A sports-statistics assistant rebuilds Claude's streamed reply into an array of blocks, creating an entry only when the first incremental update for a block comes in. After web searches, the rebuilt array has gaps and later blocks sit in the wrong positions.

In a Messages API stream, each content block begins with `content_block_start`, ends with `content_block_stop`, and has any number of `content_block_delta` events in between, including none. Its `index` corresponds to its position in the final Message's `content` array. The assistant should create each entry at `content_block_start` and place it by `index`.

These blocks arrive whole, with no deltas:

- server tool results such as `web_search_tool_result`
- `redacted_thinking` blocks, unless the request asks for token estimates
- the `fallback` block at each model boundary of a server-side fallback